A newsroom runs a research agent that hands archive lookups to two helper agents. The developer asked the identity team to approve the main agent and is wondering whether that covers the helpers.

With workload authorization grants (beta) in self-hosted Claude Managed Agents, the approval has to name the helpers too. A grant is a short-lived JWT that identifies an agent, which the self-hosted server trades for an OAuth access token at the authorization server protecting an MCP server. That authorization server must allow the ID of the agent and the ID of each subagent that calls the MCP server, for that MCP server and scope.

The developer therefore sends three IDs: the research agent and both subagents, together with the archive's MCP server and the scope needed. A rule wider than one agent admits other agents, so breadth matters when the administrator writes it.